A youth soccer league's assistant has run the forecast lookup Claude requested and now holds a line of weather text. The developer wonders where in the conversation it belongs, since no parent or coach typed it.

In the Claude Messages API, a tool's output goes back as a `tool_result` block, and that block sits inside a message whose role is `user`:

```json
{
  "role": "user",
  "content": [
    {
      "type": "tool_result",
      "tool_use_id": "toolu_01T1x1fJ34qAmk2tNTrN7Up6",
      "content": "Morning fog, then sun. High of 64°F, wind 15 mph."
    }
  ]
}
```

The block's `type` marks it as a result, `tool_use_id` repeats the `id` of the call being answered, and `content` carries the forecast. The league's code adds this message to the second request's `messages` array, after the `assistant` message that holds Claude's earlier response with the tool call.